Sometimes a person says "recording" when what they need is media output or export behavior in a Zoom Video SDK session. The advice for that situation is to clarify with the customer the distinction between the cloud recordings of Zoom Meetings and Video SDK sessions. The Zoom plugin for Claude, found at `partner-built/zoom-plugin` in Anthropic's knowledge-work-plugins GitHub repository, gives this advice in a Video SDK Linux note called "Cloud Recording (Video SDK vs Meetings)".